Which beta a Claude API context-management request needs depends on the kind of edit it contains. Compaction uses `compact-2026-01-12`. Clearing tool uses or clearing thinking calls for `context-management-2025-06-27` instead. In the Anthropic Go SDK, those two clearing edits are `BetaClearToolUses20250919EditParam` and `BetaClearThinking20251015EditParam`, and their beta can be set on `BetaMessageNewParams` by its named constant:

```go
Betas: []anthropic.AnthropicBeta{anthropic.AnthropicBetaContextManagement2025_06_27},
```